No manual cleanup of the setup Job is needed after a successful programmatic-access install of an MCP tunnel (research preview on Claude Platform), since Helm deletes it on success. There is also no need to wait for it separately: `helm install` does not return while it is still running. Both behaviors describe the setup component of Anthropic's MCP tunnel Helm chart, which provisions the tunnel's credentials and executes as a Helm pre-install hook Job.